**Q: In the concept-map template's sample drawing code, the edges get painted before the nodes so that lines sit underneath. Have I read that right?**

You have. The concept-map template of the playground skill, in the Playground plugin of anthropics/claude-plugins-official, gives this `draw()` function for the `<canvas>` element:

```javascript
function draw() {
  ctx.clearRect(0, 0, W, H);
  edges.forEach(e => drawEdge(e));  // edges first, under nodes
  nodes.forEach(n => drawNode(n));  // nodes on top
}
```

The function works in three steps. It clears the canvas with `ctx.clearRect(0, 0, W, H)`, then draws every edge with `edges.forEach(e => drawEdge(e))`, and finally draws every node with `nodes.forEach(n => drawNode(n))`. The comments in the code state the purpose of that order: edges go first so that they lie under the nodes, and the nodes end up on top.